**I've always treated Amazon Bedrock and bedrock-runtime as interchangeable. For async tools, is the model coverage identical?**

No, and neither list contains the other. For async tools, which let Claude keep working on the Messages API while a slow tool call stays open, four models appear on Amazon Bedrock (bedrock-runtime) but not on Amazon Bedrock: Claude Fable 5.2, Claude Mythos 5.2, Claude Opus 5.6 and Claude Sonnet 5.6. One model goes the other way: Claude Mythos 5 is listed for Amazon Bedrock and not for bedrock-runtime.

That leaves bedrock-runtime with 13 models and Amazon Bedrock with 10. The longer list comes with conditions, because bedrock-runtime offers async tools through InvokeModel only, not through Converse, and not in AWS GovCloud.